**`tool_use` and `tool_result` blocks (Claude API client tools)**

`tool_use` is the content block that the model may return when a Claude API request includes client tools. It represents the model's use of a tool and carries an `id`, the tool's `name`, and the generated `input`:

```json
{
  "type": "tool_use",
  "id": "toolu_01D7FLrfh4GYq7yT1ULFeyMV",
  "name": "get_stock_price",
  "input": {"ticker": "^GSPC"}
}
```

The developer runs the tool with that input. Returning the outcome is optional, and it is done with a `tool_result` block in a subsequent `user` message:

```json
{
  "type": "tool_result",
  "tool_use_id": "toolu_01D7FLrfh4GYq7yT1ULFeyMV",
  "content": "259.75 USD"
}
```